Two products at a property-management company need the same maintenance-ticket data: a chat feature built on the Messages API and a new agent for triaging repairs. The ticket system exposes an MCP server inside the company network, and the developer has been drafting a separate home-made relay for each product.

MCP tunnels on Claude Platform, in research preview with access by request, cover both cases. A tunnel routes traffic to MCP servers in a private network without hosting them. Once the tunnel stack is running inside that network, a tunneled MCP server can be added to an agent when creating a Claude Managed Agents session. In the Claude Console, that starts from **Create session** on the Sessions page.

The same tunneled servers can also be called from the Messages API, so the chat feature can use the ticket server too.